Missed meetings, prospects who stop responding and new leads left waiting are handled by a pair of light Claude skills at Anthropic. No-shows and prospects going dark trigger a notification from a skill that monitors Gmail and Google Calendar, allowing a fast follow-up. New leads are picked up through the CRM connector on a schedule during the day, each getting a drafted, personalized first touch. Business development rep John Albert, who built the Gmail and Calendar skill, described both on August 7, 2026.